**Q: I have Editor access on our Grafana Cloud account. Am I right that I already hold the role the Grafana Cloud plugin for Claude asks for?**

Yes. The Grafana Cloud plugin's listing in the Claude marketplace says you need the Assistant Cloud MCP User role, and anyone with Editor or higher has that role by default. The role is one of three requirements, though. You also need a Grafana Cloud account, which you have, and an administrator must accept the Grafana Assistant terms and conditions. Check with your administrator that this acceptance has happened, because holding the role does not cover that condition. A colleague below Editor would still need the Assistant Cloud MCP User role before using the plugin.